**Q: I've got a job that only compares our Claude Enterprise IP allowlist against a saved copy. Someone handed me a key with `write:ip_allowlist`. Will it work, and is it the right choice?**

It will work, because `write:ip_allowlist` lets an Enterprise Admin API key read the organization's IP allowlist as well as replace it. That makes it the exception among write scopes, which otherwise don't cover read endpoints.

It grants more than your job uses, though. A comparison never changes the list, and `read:ip_allowlist` provides read access alone, so that scope is the closer fit. Either way, the Admin API's IP allowlist endpoints are in beta.